**Q: Where do I change which skill registries the Legal Builder Hub trusts, and how strict it is about them?**

Both settings live in the allowlist of the Legal Builder Hub plugin, part of Anthropic's claude-for-legal repository. There are two files you can edit to add registries, remove them, or switch modes. One is `references/allowlist-default.yaml` in the repo. The other is the per-install allowlist:

```
~/.claude/plugins/config/claude-for-legal/legal-builder-hub/allowlist.yaml
```

The two modes are `permissive`, the default, which warns on anything off-list, and `restrictive`, which refuses it. If all you want is to add a registry, you can also do that with the command `/legal-builder-hub:registry-browser` instead of editing a file.